A vulnerability found in a third-party dependency of Anthropic's Rust SDK should go to that dependency's upstream maintainer. If the reporter believes the flaw also affects the SDK, Anthropic says it appreciates being given a heads-up. This guidance comes from SECURITY.md for the Anthropic SDK for Rust, a policy that applies to the code held in the anthropics/anthropic-sdk-rust repository.